After all devices have received their `inferenceIdpOidc` or `bootstrapOidc` sign-in settings, one task remains for **Auto-connect with your identity provider**, the no-click switch for managed MCP servers in Claude Desktop 20.10192.0 or later. The identity provider must allow that sign-in client to ask for access to the connector's service with no client secret. Administrators who use Okta do this by registering the client as an AI agent with **Client ID only**.